**When both retry forms fail after a Claude refusal**

Suppose server tools executed during a request that also had an output format or a forced tool, and the model then refused. Resending the original body with the refusal's token fails, and so does continuing the partial response. The token has no valid redemption path and should be thrown away. A token-free retry repeats the server tool calls and charges for them a second time, which is why your caller should be shown that cost or the error. This limit belongs to the fallback credit beta, `fallback-credit-2026-07-01`.